A cruise line's chat notifier announced "scan passed" for a shore-excursion plugin edit seconds after an administrator saved it in claude.ai, yet crew members still see the previous text.

The notifier read the wrong object. In the Claude Enterprise Plugins API, `content_scan` on the plugin object describes only the served version, the one members get. The new edit may be a waiting version: stored, but not served until its own scan reads `completed` with `pass` or `warn`. While it waits, `latest_version_id` and `served_version_id` differ.

To see that version's scan, fetch the version itself, normally the newest one:

```
GET /v1/organizations/plugins/{plugin_id}/versions/{version}
```

The notifier should not poll for the two pointers to match, since a waiting version might never be served, for example when its scan fails. Storing it might not change the plugin's `updated_at` either.